When stepping backward through a Workspace's members on the Claude API, the `before_id` query parameter needs an ID to anchor on, and the ID that opens the current page's `data` array serves that purpose. The List Workspace Members endpoint (`GET /v1/organizations/workspaces/{workspace_id}/members`) returns that opening ID in a dedicated, nullable string field named `first_id`, ready to be reused for loading the previous page.